**`workflow_run.status_ended` clears the way for session changes**

`workflow_run.status_ended` marks a dynamic workflow run as closed in Claude Managed Agents (beta). Have it for every run before you update the session's `agent`, archive the session or delete it. Get there by asking the agent to stop its runs, or by waiting. Waiting has a catch: a paused run might not end by itself. An archive or delete request should then go out when the session is `idle`.